**The `model` setting in skills and prompt hooks**

The `model` setting changed in two places in Claude Code 2.1.330. For skills that Claude runs with a `model` setting, subagents, forks, compaction and `/recap` are now left on the session's model. Skills marked `context: fork` are the exception to this change. For prompt hooks, the `model` field now accepts model aliases such as `haiku` or `sonnet`.